**My coding agent can already read our whole codebase, and honestly it does fine at that. So what does Unblocked think it's missing?**

Unblocked grants the first part: its Claude marketplace listing says "Coding agents know the code." It then argues that four things remain unknown to them. An agent does not know why the code was written that way, which of two conflicting docs is current, what a ticket decided, or what production is doing right now. Unblocked calls this missing knowledge "organizational understanding" and says that supplying it to coding agents is what the plugin does. By Unblocked's argument, an agent that finds two documents in disagreement cannot tell from the code alone which one is up to date.